**Idle as a starting state**

Idle means paused, and in Claude Managed Agents (beta) it can be the very first state of a workflow run, the execution of a multi-agent program that the agent wrote. This happens when the agent starts the run after the session's budget is reached. Such a run might send `workflow_run.status_idle` before any `workflow_run.status_running`. Raising or removing the budget makes a budget-paused run run again, with one exception: a run that an interrupt also paused does not resume that way.